With ten minutes before a meeting, an in-house counsel at a games studio wants to start setting up Anthropic's intellectual property plugin. She worries about being pulled into a long questionnaire before she knows how long it takes.

The cold-start-interview skill of `ip-legal`, in anthropics/claude-for-legal, puts that decision first. It tells Claude to open with a "fork-first" preamble, meaning an introduction whose job is to offer the choice between two paths. The preamble is kept to 3-4 short lines, and Claude asks quick-or-full before anything else. The quick setup is described as taking 2 minutes and the full setup 15 minutes.

Choosing the short path now does not lock her in. According to the preamble, she can upgrade at any time with this command:

```
/cold-start-interview --full
```